**Must every custom tool call wait for a human?**

*Just starting with Claude Managed Agents (beta) in Python. Do I show a yes/no prompt each time my tool is called?*

No. Read the call's `evaluated_permission`, as Anthropic's reference loop does (Python 3.11+, `anthropic` 2.19.0+):

```python
state = states.get(call.id, call.evaluated_permission)
if state == "ask":
    return confirm
if call.type != "agent.custom_tool_use" or state in ("deny", "closed"):
    return None
if state == "allow":
    return run
raise RuntimeError(f"Not running {call.id}: its permission is {state}")
```

`states` holds decisions and results already seen in the session's events, `confirm` prompts the user, and `run` executes the tool. A custom call that arrives as `allow` runs with no prompt, `ask` triggers one, and a denied or closed call is skipped. For any other value on a custom call, the loop raises rather than execute the tool.